"Same objective, different access" is often enough for differentiating ELA (English language arts) or science lessons, but math is held to be different because each concept compounds on earlier ones. Scaffolding by itself cannot make current material understandable to a student missing the idea from the grade before, and that missing piece is usually what blocks progress. Bypassing prerequisite identification would thus be a pedagogical compromise in math. This is the position taken in `references/math.md` of Anthropic's `k12-lesson-differentiation` skill.